A Zoom Team Chat bot whose responses are LLM-powered is the goal of the guide "Team Chat LLM Bot". Summarization, transcription, or assistant logic built on Zoom data surfaces goes to "AI Integration", and bringing Zoom AI Companion capabilities into an app workflow goes to "AI Companion Integration". Collaborative browsing between customer and agent is handled by "Customer Support Cobrowsing", and guided form filling by "Form Completion Assistant". The Zoom plugin for Claude in anthropics/knowledge-work-plugins links each from its `zoom-general` use-case index.